No admin rights is the rule when choosing a GitHub token for Claude Code sessions in a self-hosted environment. With a classic token, meet it by using a bot account that holds no admin role on a repository, an organization, or the site. With fine-grained and GitHub App tokens, leave out administration permissions. This guidance applies to tokens saved for the self-hosted Agent Proxy, the public beta proxy in your network that attaches the token to allowed requests, since anything the token can reach is usable by sessions.